**`always_awake` as a starting mode for Claude Tag on-call channels**

`always_awake` is the Claude Tag reply mode in which Claude reads a Slack channel, replies when it can help, and doesn't stop reading on its own. It can be a channel's starting mode when the channel stores no reply mode and a person attached it to an on-call setup before Claude's first use. That person can pick another mode. This matters when interpreting a `null` `reply_mode` in the Claude Tag API, a beta for Claude Enterprise organizations only.